A departing contractor took the laptop that held the files for an add-on, and Rashid, a site reliability engineer, needs the contents of the release stored in his company's Anthropic organization saved to disk.

`client.Beta.Organization.Plugins.Versions.Download` does this. It is a beta method in the Anthropic Go SDK (anthropic-sdk-go) that retrieves the content of one version of an organization plugin through GET /v1/organizations/plugins/{plugin_id}/versions/{version}/content. Two details matter. The string after the context is the version, not the plugin ID. The method also returns a raw `*http.Response` instead of a typed struct such as `*anthropic.BetaPluginVersion`, so Rashid reads the body with Go's standard library.

```go
// params is an anthropic.BetaOrganizationPluginVersionDownloadParams
resp, err := client.Beta.Organization.Plugins.Versions.Download(ctx, version, params)
if err != nil {
	return err
}
defer resp.Body.Close()
_, err = io.Copy(file, resp.Body)
```